The macOS architecture reference in the Meeting SDK skill of the partner-built Zoom plugin, published in the GitHub repository anthropics/knowledge-work-plugins, describes a macOS Zoom Meeting SDK app as four layers. First comes the app shell, which is the AppKit/Swift UI integration layer. Second is the meeting coordinator, a state machine for joining and starting meetings. The third, the SDK service/controller layer, consists of the `ZoomSDK` class together with service delegates. A backend signing/token service is the fourth layer.